**`ApiKey = null` and `AuthToken = null` in C# `ClientOptions`**

`ApiKey = null` and `AuthToken = null` stop the Anthropic C# SDK from also sending a credential that it finds in `ANTHROPIC_API_KEY` or `ANTHROPIC_AUTH_TOKEN`. They are paired with `ExtraHeaders` when a proxy needs the key in `X-Api-Key`, because v13 (Claude API version `2026-10-21`) sends `ApiKey` as `Authorization: Bearer <key>`.

```csharp
AnthropicClient client = new(
    new ClientOptions
    {
        ApiKey = null,
        AuthToken = null,
        ExtraHeaders = new Dictionary<string, string> { ["X-Api-Key"] = apiKey },
    }
);
```